# Decision guide: which TypeScript Agent SDK version does your message handler need?

Several message types and fields in `@anthropic-ai/claude-agent-sdk` have a minimum release. Find the needs that apply to your application and install at least the highest version among them.

| You need to | Use | Minimum version |
| :- | :- | :- |
| Follow a long-running control request | `SDKControlRequestProgressMessage` | v0.3.203 |
| Detect a truncated reply | `aborted` | v0.3.214 |
| Read the `/context` report as data | `context_usage` | v0.3.232 |
| Recognize missing cloud credentials | `'cloud_credential_error'` | v0.3.267 |
| Attribute output to a subagent | `agent_id` | v0.3.292 |

**Control request progress** arrives with `type: "system"` and `subtype: "control_request_progress"`. Use `request_id` to find which of your client's requests it concerns. The `status` is `"started"` or `"api_retry"`.

**`aborted`** is `true` on an assistant message that an interrupt or abort cut off before the stream completed. Expect no `stop_reason` and possibly a half-finished word. A normal completion leaves the field out.

**`context_usage`** (`SDKContextUsage`) is attached only to the assistant message that answers a `/context` prompt. To support older versions too, fall back to the markdown table in `message.content` when the field is absent.

**`'cloud_credential_error'`** is a value of the assistant message's `error` field. It means Claude Code couldn't obtain usable AWS, Google Cloud or Azure credentials on the machine it runs on. SDK v0.3.267 bundles Claude Code v2.1.267, but Azure has a higher requirement of Claude Code v2.1.317 or later.

**`agent_id`** identifies the subagent behind an assistant message and is missing on the main thread. Its value is the `task_id` of that subagent's `task_started` and other task events, and it survives a resume. A nested subagent's messages carry the nested subagent's own ID, not its spawner's.